**Decision guide: does your Claude agent need the memory tool?**

The memory tool gives Claude a persistent directory of files, addressed under `/memories`, that it can use from one conversation to the next. Four questions help decide whether to adopt it.

**Does the work match a use case?** The tool fits agents that must carry a project's context through several sessions, agents that should bring earlier feedback, decisions and interactions to bear on new tasks, and agents that grow a knowledge base gradually.

**Is the context window under pressure?** Long-running sessions can overwhelm the context window if all relevant material is loaded up front. The memory tool offers just-in-time context retrieval as the alternative: the agent notes what it learns in files and fetches them on demand, leaving the active context for the current task.

**Can your application host the storage?** The tool operates client-side. Claude issues requests for file operations and your code executes them, so you need to supply the storage and the handler. In exchange, you choose where and how the data is kept and you control its retention. The tool is eligible for zero data retention (ZDR), and Covered Models are subject to restrictions.

**Are your model and platform covered?** All Claude 4 and later models have the memory tool. Its status is stable on each of these platforms:

- Claude API
- Amazon Bedrock, including bedrock-runtime
- Claude Platform on AWS
- Claude Models on Google Cloud, both Anthropic managed and Google managed
- Microsoft Foundry